Lucía is running a lunchtime demo for colleagues who build on Azure and .NET, and she has ten minutes to show what Claude can do with Microsoft's official documentation. She needs a few questions that cover different kinds of lookup.

The marketplace listing for the Microsoft Docs plugin suggests four example prompts that she can use as written:

- "How does Cosmos DB partitioning work?"
- "Find the quickstart guide for Azure Functions in Python"
- "Show me code samples for the Azure Blob Storage SDK in C#"
- "Verify that the method HttpClient.GetStringAsync exists in .NET 8"

Each shows something different. The first asks for an explanation of a concept, and the second asks for a specific guide. The third requests code samples in one language, and the fourth checks that a method exists in a named .NET version.